A property manager has a rental application PDF with no fillable fields and asks Claude to complete it. The automated extraction of the form's structure found most text labels and square boxes, but the round yes/no bubbles are absent from the results.

FORMS.md, the form-filling guide of the pdf skill in Anthropic's anthropics/skills GitHub repository, has a method for this case, called "Hybrid Approach: Structure + Visual". It is meant for non-fillable PDFs where structure extraction works for most fields but misses some elements, such as circular checkboxes or unusual form controls. Round bubbles are missed because extraction detects only square rectangles as checkboxes. The hybrid method keeps the extracted coordinates for the detected fields and uses visual analysis of page images for the missing ones.